**Q: With `CLAUDE_CODE_SUBAGENT_MODEL_FORCE` turned on, can a single subagent still opt out through its own `model` field? And does "force" catch literally everything?**

No to both. For as long as `CLAUDE_CODE_SUBAGENT_MODEL_FORCE` is on (Claude Code v2.1.257 or later), Claude Code disregards the `model` field in subagent definitions, so a file that says `model: opus` gets no special treatment. Claude also loses the ability to pass a model when it starts a subagent.

Two kinds of subagent are outside the override and keep running on the model of their parent conversation:

* A fork
* A skill that runs in a subagent with `model: inherit`

Seeing either of those on the parent's model doesn't mean the variable failed.